A legal department coordinator at a restaurant group looks after a dozen subsidiaries registered in several states. She needs one calendar of what each must file and when, and a way to pass it to a colleague who works in spreadsheets.

The Entity Management module of Anthropic's Corporate Counsel Plugin (claude-for-legal repository) offers this command:

```
/corporate-legal:entity-compliance
```

It maintains a compliance calendar tracker in YAML, a plain-text data format, and supports five operations: init, report, update, audit and export. The tracker covers filing deadlines by entity and by state. It also offers a health audit, ingestion of CT Corp reports, and CSV export, which gives her colleague the spreadsheet-ready file. Filing itself is one of the consequential actions that the plugin gates behind explicit confirmation.